**Q: I review inbound webhook handlers before they ship. What checks and limits does the Worker in the claude-quickstarts Cloudflare Containers demo apply?**

The Worker, `src/index.ts` in `managed-agents/self-hosted-sandboxes/cloudflare-containers/`, screens the request first. It accepts POST only, caps the body at 1 MiB, and checks the webhook's signature. After that it works through the self-hosted environment's queue, polling for a work item and acking it, and repeats until the queue is empty, handling 25 items at most. The work items get a check of their own: the Worker skips any item whose environment or ID shape is wrong.